Ten minutes before a budget meeting, Hiroshi, who manages software tools for an engineering firm, gets a message from his director asking about the company's Claude Enterprise costs. He would rather ask a question in plain words than export data and build a table.

Analytics Chat in Claude Enterprise is the feature for this: it gives admins natural language answers about cost. Anthropic includes it in the lightweight setup described in its webinar "Controlling Cost and Maximizing Value: Guidance for Enterprise Admins," which Anthropic says one admin can turn on the same day. The webinar lists Analytics Chat among the tracking and reporting tools, alongside the analytics dashboard, the spend report CSV export and the Analytics API. If Hiroshi later needs a file or data feed, those last two serve that purpose.